Claude Platform on AWS is an alternative to calling Claude on Amazon Bedrock, and Anthropic operates it. Billing goes through AWS Marketplace. Feature access is typically same-day. For teams already using Claude through Bedrock, such as on the `bedrock-runtime` endpoint with its `InvokeModel` and `Converse` APIs, a migration guide covers the move.